Marisol, a backend engineer, has worked through Anthropic's latency optimization notebook and wants to check its timing numbers against the raw data before she repeats them to her team. That data sits in the anthropics/claude-cookbooks GitHub repository, in the folder `latency_optimization/results`.

Three files hold it. `sweep.jsonl` covers 33 settings run with prompt caching on. `baseline.jsonl` covers a single setting run with no `cache_control` on any request. `race.jsonl` is the final run behind the part of the notebook headed "Putting it all together".

All three share one unit of record: each line is one task attempt. When Marisol opens any of them, a line tells her about one try at one task, and fields that describe individual model calls, such as `call_secs`, carry one entry per call made during that attempt.